**Q: I mostly use Claude Code through the VS Code extension. If I reopen a conversation I left in plan mode, does it stay in plan mode? A teammate on an older build says it doesn't for them.**

In the extension's chat panel, a conversation that ended in plan mode resumes in plan mode, apart from some exceptions specific to VS Code. Your teammate's version may explain the difference: restoring plan mode in VS Code needs Claude Code v2.1.246 or later.

The same minimum version applies to the non-interactive path, `claude -p --resume` and `claude -p --continue`. That path adds conditions of its own, including that you pass `--permission-prompt-tool` so Claude Code can present the plan for approval.